The cancel handler of a subtitle translation service always appends a "stopped" result to the saved conversation. Sometimes the history already ends with a partial report on that same job, one that Claude never answered.

Ending an async tool call early on the Claude API means putting a `failed` result in `messages`, and where it goes depends on what follows the call's last result. If a response from Claude comes after that result, the handler adds the `failed` result. If no response follows, the handler replaces the last result and doesn't add a second, since a message holds only one result per call.

When the replaced block is a progress update (a late result with `"status": "running"`), its output has to be copied into the new result or it is lost. A note that episodes 1 to 4 were translated therefore moves into the `failed` result's `content`, after the job ID.